An IT administrator is writing a checklist for teams who reach different clouds through the company's LLM gateway, a proxy between Claude Code and the model provider. She wants each team to know what a correct setup looks like on screen. The **Status** tab that Claude Code's `/status` command opens labels its rows by provider. Teams routed to Google Cloud's Agent Platform should see `Vertex base URL` and `GCP auth skipped`. Teams on Microsoft Foundry see an auth skipped row only if they set `CLAUDE_CODE_SKIP_FOUNDRY_AUTH`, so its absence is expected for someone who passes a key in `ANTHROPIC_FOUNDRY_API_KEY` without that variable. Where traffic also passes through a corporate proxy, a `Proxy` row displays the proxy URL.